# A note to a new teammate on our Claude API prompt caching

Welcome aboard. Before you touch the request builder, here is how caching got into our integration and which habits keep it working.

Setting it up was the small part. The Claude API offers automatic caching, which places the cache breakpoints (the markers that end a cacheable prefix) for you. The other quick route is the Claude API skill that ships with Claude Code, which adds caching to existing code from one prompt:

```text
/claude-api add prompt caching to this integration
```

When Anthropic ran that skill on its own measurement code, it marked the system block and each of the two most recent user turns, three breakpoints in total.

Keeping cache hits takes more care. The cache compares the start of each request against what it stored, byte for byte, in a fixed order: tools, system prompt, messages. From the first differing byte onward, the content is written again and billed as a cache write instead of a cache read.

Two rules follow for our code.

First, anything that varies per request, such as a timestamp or a queue position, goes at the end of the newest user turn, after the last breakpoint. In an Anthropic test, a status line of just 25 tokens at the front of the system prompt made every request rewrite the whole conversation. The same line at the end of the newest user turn left the cache read intact.

Second, do not tidy the history. A turn that said "queue position 7" an hour ago must still say so when we resend it. Stripping or refreshing that stale line changes bytes in the middle of the prefix, and the match ends there.